**Q: On call and staring at a Claude API failure that starts with `messages.` plus a number, then says the effort "differs from" the one "in effect before it". Cause and fastest fix?**

The cause is a per-message effort change, meaning effort set to a new level partway through the conversation, in a request that has thinking off. The full template of this 400 `invalid_request_error` is:

```text
messages.{i}: output_config.effort '{level}' differs from the '{current}' in effect before it; effort cannot change when thinking is disabled on this model. Use effort '{current}', or enable thinking.
```

Two fixes work. Delete the effort change so the conversation stays at `{current}`, which lets thinking remain off. Or switch the request to adaptive thinking: leave out `thinking`, or send `{"type": "adaptive"}`.